Writing C#, PHP or Ruby code that calls Claude models on Google Cloud's Agent Platform? That offering is Claude Models on Google Cloud (Google managed), and the Anthropic SDK clients for it are `AnthropicVertexClient` in C#, `Anthropic\Vertex\Client` in PHP and `Anthropic::VertexClient` in Ruby. If the project instead uses the Anthropic-operated Claude API, known as Claude Models on Google Cloud (Anthropic managed), these are the clients:

```text
C#:   AnthropicGoogleCloudClient
PHP:  Anthropic\GoogleCloud\Client
Ruby: Anthropic::GoogleCloudClient
```